**Q: When the issuer rotates its signing keys, will the Claude Tag sample gateway start rejecting good tokens because its cached keys are stale?**

The `claude-tag-wif-gateway-sample` is built to absorb key rotation. It keeps a cache of the issuer's published keys, and when a token names a key id (`kid`) that the cache does not hold, the cache refreshes once before the gateway rejects the token. A newly published key gets picked up by that refresh, while a key id that is still unknown afterwards leads to rejection. This behavior implements the troubleshooting advice in the Claude Tag documentation, and the code is in `gateway/jwks.py`.